Why would a self-hosted Claude Managed Agents server need an SMTP server at all? There are two events that it reports by mail: new high-risk sessions turning up in a daily check, and an agent being paused. Both messages come from the feature called risk detection. Before you connect the mail server, make sure that all of your servers, not only some of them, have been upgraded to a release containing that feature.